**Empty `thinking` blocks still go back to Claude Fable 5.2**

`thinking` blocks in a Claude Fable 5.2 response are returned to the Messages API exactly as received, on every turn. The rule has no exception for blocks that are empty, so history-building code shouldn't filter those out. The blocks don't carry over to the older model, however. Claude Fable 5 can't read them, and when a router or fallback hands it a conversation begun on Claude Fable 5.2, it proceeds without Claude Fable 5.2's blocks.